**A replay of old traffic triggered a fresh web search. I thought replays were inert?**

Only partly. When you resend a captured Claude Messages API request, for example to test preserved thinking on Claude Fable 5.2, your application's own tools don't run, because the capture already contains their results. Server-side tools are different. Web search, code execution and MCP connectors execute on the API side, and they run again if the model calls them. Every replayed request is also billed.

To block calls, set `tool_choice` to `none` on each request that declares tools, which `drop_block_probe.py` does for you. Keep the tools themselves in the request, since the tool set is part of what the preserved-thinking check compares.